A podcaster printed his Claude profile link on flyers, and listeners now say it leads nowhere. In his inbox is an email from Anthropic saying his username was changed.

With Claude profiles, in beta on Ultra plans, Anthropic may change, remove, or reassign a username, change or remove parts of a profile, or turn a profile off, including when its rules aren't followed. After a username change, links to the old username stop working and don't forward to the new one. He needs to hand out his new profile link instead.

Removal has larger effects. Had Anthropic removed his username, the profile would have become private, and its name, bio, links, and collections would have been removed. Any photo he added would have stayed on his account.